A manual spot-check is a before/after review of a handful of real answers, used when a Claude API workload has no outcome check of any kind. Its authority is limited. It can gate free wins, the cost changes like prompt caching that are not meant to lower quality and are then measured on cost only. It can never clear a tradeoff lever such as effort, budgets or model choice; those stay unapplied proposals.